An organization's own settings can block a request to create a Claude Tag Bundle, a named set of access for Claude in Slack, and the beta Create Bundle endpoint then answers with HTTP 403. If remote sessions are not enabled, the code is `remote_sessions_not_enabled`. When the compliance configuration keeps Claude Tag from storing anything new, the code is `compliance_configuration_restricted`. Where changes through the Claude Tag API have not been enabled, the response carries `claude_tag_writes_not_enabled`.